**Two months in which one person holds two MCP release roles**

For two months, one person in the Model Context Protocol (MCP) project holds two posts: secondary release manager for the release being finished and primary release manager for the next one, whose planning they lead with the newly chosen secondary. The release in progress remains the responsibility of the outgoing primary until it is published. Outstanding issues and their owners go into handoff notes, which the release managers complete on release day. This arrangement comes from the two-month overlap between MCP release cycles.